# Design Note: A Weekly Metrics Readout on Claude Cowork

**Problem.** The question "why did the number move" comes up every week, whether or not anyone has had time to investigate. The answer, a written narrative with charts, should be ready before Monday standup and should look the same whichever PM owns the metric.

**Design.** Three Claude Cowork features each handle one part of the problem.

*A project holds the context.* The data exports live in a working folder, which Claude reads from and writes to. Because the narrative is written weekly, a project is created from that folder, and metric definitions, instructions and memory remain attached to it.

*A scheduled task handles the timing.* It can be created from Scheduled in the sidebar or by asking Claude:

```text
Set up a scheduled task for every Monday at 7am: run /metrics-review for the prior week, write the narrative and charts to Product/metrics/<week>, and flag anything that moved more than 10% week over week.
```

The resulting task, "Weekly metrics narrative", runs every Monday at 7:00am. It applies `/metrics-review`, the metrics analysis skill from the Product Management plugin, to the prior week's data, isolates what drove the change, and writes the explanation and charts to that week's folder.

*A shared skill provides consistency.* Once customized, `/metrics-review` contains the team's metric definitions, the order in which segments are tried, and the format of the narrative. Sharing it with teammates lets every PM explain a movement in the same structure, so the weekly readout does not vary with its author.